**Q: I assumed sending `"read_only_repositories": null` would leave a Claude Tag Bundle's read-only repos alone. Is that right?**

No, null wipes that list. In the Claude API's beta Update Bundle Repositories call, null and `[]` both clear whichever list they are sent for. The way to keep a list unchanged is to omit its key from the body altogether. The same rule applies to `repositories` (write access) and `read_only_repositories` (read-only access).

This body replaces the write list and keeps read-only access as it was:

```json
{ "repositories": ["acme/api"] }
```

This one empties the read-only list and leaves write access as it was:

```json
{ "read_only_repositories": [] }
```